**Post-incident review: risk detection reviews disappeared after a retention edit**

*System: self-hosted Claude Managed Agents on Docker Compose. Feature: risk detection, which reviews agent sessions and flags risky ones.*

**Background.** The database had been accumulating reviews. That is expected: reviews are kept with no expiry, and they remain after their session is deleted. `risk_detection.retention_age` (environment variable `CMA_RISK_DETECTION__RETENTION_AGE`) has no default value, and while it is empty nothing is deleted.

**The change.** An operator wanted a one-week window. On Docker Compose and Kubernetes these settings go in the server's settings file, not in variables, so the operator edited the file. Each dot in the key is a nesting level, and the key was added to the existing `risk_detection` section:

```yaml
risk_detection:
  retention_age: 168h
```

The operator then applied the change.

**What happened.**

1. The server started normally. The value was under `672h`, but `serve` wasn't set and the server offered risk detection, so it used `672h` in place of the shorter value.
2. About a minute after the change was applied, deletion of reviews and past checks began.
3. A colleague who still wanted the older reviews turned risk detection off. Deletion continued, because turning the feature off doesn't halt it.
4. The deleted records couldn't be brought back, since this deletion can't be undone.

**Findings.** The team assumed that a too-short value would be rejected. The server refuses to start over a value under `672h` when `serve: true` is written explicitly. With `serve` unset, it substitutes `672h` and still deletes data.

**Action items.**

- Treat `672h` as the shortest window that takes effect.
- Get agreement on any `retention_age` value before applying it, not afterward.